Once you have ended all active sessions of your Claude account from Settings > Account at claude.ai, none of your previously signed-in devices has access until you prove your identity again. This applies to any device you want to use next. Getting back in takes one of two authentication methods: a login link that arrives at your email address, or Google login.